**The DocumentMCP example server**

DocumentMCP is the document management server built in the Claude Academy lesson on defining tools with the Model Context Protocol (MCP), written for version 1 of the MCP Python SDK. It holds all documents in memory in a simple dictionary, where each key is a document ID and each value is that document's content. The server has two core tools: `read_doc_contents` reads a document and `edit_document` updates one.

```python
mcp = FastMCP("DocumentMCP", log_level="ERROR")
```